Two teams at a résumé-builder startup use Claude in different ways. One prototyped with an Anthropic organization it opened long ago, and the other runs production on Amazon Bedrock with only an AWS account. The CTO would like to bring both onto Claude Platform on AWS, the Anthropic-operated platform billed through AWS Marketplace, by flipping the old organization over.

That conversion isn't possible. Signing up for Claude Platform on AWS creates a new Anthropic organization, and existing organizations can't be converted. The prototype team should plan a move into the new organization rather than a switch on the old one.

For the production team, the organization itself is a new element. Amazon Bedrock requires no Anthropic organization, whether through `bedrock-mantle` or `bedrock-runtime`. New organizations on Claude Platform on AWS are placed on the Start usage tier, so rate limits deserve a check before production traffic moves.